A backend developer is three hours into a refactor and about to leave for a long lunch. He plans to shrink the conversation at some point and wonders whether to do it now or when he gets back.

Now is cheaper. Lydia Hallie's August 14, 2026 article on Claude Code recommends running this before a break from the keyboard:

```
/compact
```

The command replaces the conversation with a shorter summary. Writing that summary is much cheaper while the old conversation is still in the prompt cache, the state the server keeps from recent requests so it doesn't have to process the same tokens again.

The cache expires after an hour on a subscription, or after five minutes on an API key unless `ENABLE_PROMPT_CACHING_1H=1` is set. If he returns after it has expired, the next turn processes the whole conversation again.